**I assumed `research-start` goes straight to statutes and Westlaw queries. Is that its first move?**

It isn't. Step 0 of the `research-start` skill, in Anthropic's legal-clinic plugin, tells Claude to read the clinic's own seed documents before building the research roadmap. Seed documents are files that the supervising attorney uploaded at cold-start: the handbook, filing guides, local court rules, intake forms, example case files and prior memos. The skill's case for putting them first is that they are pre-vetted and jurisdiction-specific, and it claims they "will beat any Westlaw query on the first 20 minutes of a student's research." Statutes and search terms still come later in the roadmap.